A consultancy is writing a shared style guide for apps that draft grant proposals with the Claude API. One rule reads "end every error chain with `APIStatusError`", and the TypeScript developer objects that she cannot find that class.

She is right: the Anthropic TypeScript SDK has no `APIStatusError`. The base class, meaning the general parent that catches whatever the specific clauses missed, varies by language:

| SDK | Base class |
|---|---|
| TypeScript | `APIError` |
| Python | `APIError`, `APIStatusError` |
| Ruby | `APIStatusError`, `APIError` |
| PHP | `APIStatusException`, `APIException` |
| Java | `AnthropicServiceException` |
| C# | `AnthropicApiException` |

The guide works better with one line per language. In TypeScript, the fallback check is `err instanceof Anthropic.APIError`, placed after the checks for specific classes. In Java it is `catch (AnthropicServiceException e)`, and in C# it is `catch (AnthropicApiException e)`.